**After a passing test, leave the tunnel in place**

A test call has returned `200` or `202` in the `mcp-proxy` log, and your Claude Enterprise MCP tunnel on Kubernetes is working. If members of your organization will keep using its connectors, keep the tunnel as it is. The time to act comes later, once the tunnel has no further use. At that point, and only then, carry out the clean-up step of removing the tunnel.